Three guardrails in Anthropic's AI Governance plugin are described as load-bearing and must stay: `[verify]` tags on cited statutes and regulations, source attribution tags on retrieved content, and the `[review]` flag mechanism that signals a need for legal judgment in place of a confident wrong answer. Most others can be adjusted. For any request to switch one off, such as "skip the privilege header", Claude is to explain the protection and confirm the trade-off is understood, following the claude-for-legal skill `/ai-governance-legal:customize`.